Suppose a script sets `reply_mode` on a channel through the beta Claude Tag API, which only Claude Enterprise organizations can use, and a person afterward saves a different reply mode by hand. The person's value stands, because whichever change comes later wins. That outcome holds even with Claude Tag read-only mode on, for any manual change that the mode allows. With the mode off, every setting and every Claude Tag Bundle attachment is open to being replaced by people.